# Handover notes for a new operator of self-hosted Claude Managed Agents

You are taking over a server that our team runs, along with its database and sandboxes. Four things will shape your first week.

**Nobody at Anthropic can get in.** Anthropic has no remote access to the server or its log, and no credential that the server accepts is issued or held by Anthropic. If a credential works, it has one of three origins: we set or created it, our identity provider issued it, or the server generated it. The token that accompanies each piece of work handed to a worker is of the third kind.

**Workers call the server.** Workers take work from the server and run the agent's shell and file tools. They connect to the server, as our applications do. The server never dials a worker, so when a worker goes quiet, check its path to the server.

**Know the listeners.** API requests use one address and port, `127.0.0.1:8400` by default, reachable only from the same machine until `server.addr` changes it. The console webpage is served there too unless it has been turned off. Two further listeners stay closed until enabled: Prometheus metrics, by default on `localhost:9464`, and the listener for the egress gateway (an optional proxy between sandboxes and the internet), by default on port 8410 on every interface.

**Don't hand out the server API key.** It is for administrators. Other callers come in through single sign-on, with their groups mapped to the `developer` or `user` role. In a deployment dedicated to one trust level, assign roles only to callers allowed at that level, and leave `default_role` unset.